**When reconnecting does nothing on an older Claude Code**

A user runs `/chrome` in Claude Code, picks "Reconnect extension", and Claude's browser tools remain unavailable. One explanation is the age of the installation: releases earlier than v2.1.290 did not restart a failed connection to the Claude in Chrome extension when that option was chosen. For anyone on such a release, the fix is to update Claude Code.